A research lab's team lead cares about the spending caps of his own group and no one else's in the organization. He builds the member list in Terraform, and on one run the report comes back empty.

He is using the `user_ids` argument of `anthropic_beta_effective_spend_limits`, a data source in the Anthropic Terraform provider (public beta). This optional list of strings restricts the report to the members named, each given by tagged user ID, which has the form `user_...`.

```hcl
data "anthropic_beta_effective_spend_limits" "team" {
  user_ids = ["user_..."] # placeholder for real tagged IDs
}
```

Two rules apply. The list accepts at most 100 entries, and an empty list matches nothing. His member list had come out empty on that run, which explains the blank report.